The Code w/ Claude 2026 session titled "Fighting financial crime with Claude Cowork" named four topics in its description. Two concerned MCP: in-house MCPs and MCP gateways. The third was evals, meaning evaluations. The last was deploying critical workflows in production for analyst teams. These topics sat under the session's broader theme of using Claude Cowork in high-stakes workflows.